The Claude Tag API attaches a Bundle to a Slack channel or workspace and detaches it again. A Bundle is a named set of access for Claude, and the API can also modify parts of it. Those parts include the instructions for Claude, GitHub repositories, the plugins that the Bundle loads, credentials for outside services, and allowed and blocked domains. The API is in beta and available only to Claude Enterprise organizations.